The sample file `known-noise.md`, from Anthropic's "Ship Your First Managed Agent" workshop in anthropics/cwc-workshops, names three kinds of log lines as noise in the workshop's fictional e-commerce stack. First come `upstream identity-provider timeout` messages from auth, lasting a minute or two a few times a week: idp.internal blips, the circuit breaker opens and closes, and logins recover on their own. These do not page and are to be ignored unless they last more than five minutes. Second are `GC pause` warnings under 400ms on any service, which the file calls "Normal." Third are `healthcheck OK` debug lines, marked "Volume only."